You add context editing to a Claude agent that already uses prompt caching, and you want to know whether the change helped. Look at the overall result, because trimming levers on Claude Platform affect the cache and affect each other. Part of that check is confirming that the cached prefix, the opening portion of the request that the cache matches, survived the change. The tool for that confirmation is cache diagnostics, and it is worth using each time a lever is added or adjusted.